**Q: One of our Claude for Government tenant admins left last week and IT deactivated her in our directory. That clears her admin status automatically, right?**

No, it doesn't. A deactivation from your directory doesn't take a person off the tenant administrator list in Claude for Government. When an administrator leaves, another tenant administrator has to remove them on the Admins page of the tenant admin portal by clicking **Remove** next to their name. The removal takes effect immediately.

Make this a separate item in your offboarding steps, alongside the directory deactivation. Check her admin API keys at the same time: any admin API key that she created or was given keeps working after removal until you revoke it.